An operations manager at an investment firm is writing an internal guide and wants to tell deal teams what order of events to expect when Claude helps draft a paper for the approval committee. The ic-memo skill, found in Anthropic's `anthropics/financial-services` GitHub repository, sets out a workflow of three steps for an investment committee (IC) memo.

Step 1, "Gather Inputs", collects material about the deal from the user or from prior analysis in the session. Step 2, "Draft Memo Structure", follows the skill's standard IC memo format. Step 3, "Output Format", sets the form in which the memo is delivered, a Word document by default. The manager's guide can thus advise teams to have their deal materials ready first, since gathering them comes before any drafting.